**Q: I maintain a bunch of plugins side by side in a `plugins` directory. As far as I know, `--plugin-dir` only handles a single plugin, so I list each one. Has that changed?**

In Claude Code v2.1.265 or later, you can pass the parent folder once:

```bash
claude --plugin-dir ./plugins
```

Claude Code looks at the top level of the folder to decide what it is. If the folder has no `.claude-plugin/` directory and no plugin components there, Claude Code treats it as a folder of plugins. Each immediate subfolder that has a `.claude-plugin/plugin.json` manifest and a name without a leading `.` then loads as its own plugin for that session. On versions earlier than v2.1.265, keep repeating `--plugin-dir` for each plugin directory or `.zip` archive.